**Design note: telemetry and usage visibility on third-party Claude Desktop deployments**

An administrator of a third-party (3P) Claude Desktop deployment has four related changes from July 2026 to account for when planning observability.

*The default state.* Starting with v1.24012.0 (2026-07-21), telemetry on deployments configured by a bootstrap server defaulted to disabled until that server explicitly enabled it. Before the release, only FedRAMP hosts behaved this way. A design that expects telemetry on such a deployment therefore needs the server to turn it on. The release also made it possible to disable error and usage reporting through bootstrap configuration.

*Traces.* The `otlpTracesEnabled` key, introduced as a beta in v1.22209.0 (2026-07-16), additionally exported OpenTelemetry traces from Cowork tasks and Code sessions to the configured collector, the endpoint that receives the deployment's OpenTelemetry data.

*Attribution.* Version v1.24012.0 added `enduserAttribution`. It placed the signed-in user's identity in the sidebar, the account menu and the Code tab, and attached that identity as the OpenTelemetry `enduser.id` attribute on telemetry sent to the collector. Administrators can turn it off. Where a static `enduser.id` already exists, that value is kept. New configurations should use the spelling `endUserAttribution`, corrected in v1.25927.0 (2026-08-04); the earlier spelling is still accepted but records a configuration warning.

*In-app totals.* For custom deployments, v1.24012.0 put a Usage page in Settings that showed token usage across Chat, Cowork and Code.

These pieces answer different questions. Traces and the `enduser.id` attribute travel to the administrator's collector, while the Usage page is read inside Claude Desktop itself.